Tools, files, network connections, and data are the four kinds of things that an agent's rules govern when a self-hosted sandbox in Claude Managed Agents uses NVIDIA OpenShell as its runtime. Enforcement of those rules happens outside the agent, and OpenShell is what carries it out. Anthropic's Claude changelog described this arrangement on Sep 28, 2026, when it announced the OpenShell runtime option as a public beta.